An organization that deploys HTTP hooks to Claude Code and wants to restrict the environment variables those hooks put into headers has to place the restriction in managed settings. For hooks that the organization did not deploy, any settings file will do. In both cases the key is `httpHookAllowedEnvVars`, and the variable names listed in different settings files combine into one merged list.